An end customer whose organization has no approval for an Anthropic program gains none by accepting a platform's enrollment link. Approval and connection are separate things on Claude Platform. Where the customer's organization is approved, the program reaches the requests that include their user profile ID, apart from Cyber Verification Program access levels, which need switching on separately. The connection that makes this possible is the user profile link created in Anthropic's Verification Portal.